A customer support team of twelve relies on one common Claude Enterprise project holding tone guidelines, refund rules, and template files. After the company's move to its own cloud provider, Colm, the team lead, starts emailing the guidelines around for each agent to paste in.

In Claude Desktop on 3P (Claude Desktop on a third-party inference provider), projects live on each user's computer and aren't shared with other users. The recommended replacement for a shared project has two parts:

- **Shared instructions and reference material:** Package them as a skill or plugin and distribute it to everyone. Admins can share skills with everyone through a plugin marketplace.
- **Shared files:** Keep them in the file sharing or repository tools the team already uses.

Colm asks his admin to distribute the guidelines and refund rules as a skill, and he moves the templates to the team's shared drive.